Tokens for Claude Desktop's bundled Microsoft 365 connector come in two kinds on third-party (3P) deployments. Continuous Access Evaluation tokens, requested by default on both broker and browser sign-ins, may last about 28 hours at most, yet Microsoft revokes them within minutes if an administrator revokes sessions or a tenant network policy stops allowing them. Standard tokens last one hour. The choice is made with `continuousAccessEvaluation` in the Microsoft 365 entry of `managedMcpServers`, added in v1.49585.0 (2026-09-08): `enabled` is the default, and `disabled` keeps one-hour tokens for all sign-in paths.